`supplier-quote-request`, a skill in Anthropic's Claude for Manufacturing plugin, assembles the RFQ (request for quotation) package sent to suppliers and reports exactly which items a complete package needed that it could not find. It dictates the format of returning bids so they can be compared: unit price at each quantity, tooling priced separately, and lead time split. The skill stops outright when the drawing revision in the plant's library disagrees with the ERP (enterprise resource planning) system. It also warns loudly if a part has exactly one qualified supplier.